Analyzing data from cross-chain bridges and messaging protocols has its own methodology playbook in the Allium plugin, a blockchain data plugin in the Claude marketplace. Four protocols are named in its description: CCTP, LayerZero, Wormhole and Across. Canonical/application bridges and general lock-and-mint flows are within its scope as well. The playbook works on Allium's data and is listed as `bridge-analysis`.